The board-minutes skill in Anthropic's corporate-legal plugin requires Claude to confirm that quorum was present, and to stop and flag the problem before drafting if it was not. Its wording is direct: "Do not produce minutes that imply a valid meeting occurred." Claude is to surface the question to outside counsel, because the remediation path, which may be ratification, re-meeting, written consent or something else, depends on the state of incorporation and the nature of the action.